Extended thinking is the mode in which Claude thinks against a token budget. Claude Managed Agents uses it on Claude 4.5 models, in place of the adaptive thinking that it uses on other models. The budget is fixed, and the developer can't change it. This differs from a Messages API request, where extended thinking, which is deprecated, is `type` `"enabled"` and the caller supplies a required `budget_tokens` value.